**Translation table: one Messages API request in `ant` YAML, `ant` flags and Python**

A request to the Claude Messages API has the same three parts in a shell and in the Python SDK: a model, a token limit and a list of messages.

| Part | `ant` flag | `ant` YAML key and Python argument |
| --- | --- | --- |
| Model ID | `--model` | `model` |
| Token limit | `--max-tokens` | `max_tokens` |
| Messages | one `--message` per message | `messages` |

This flag version calls Claude Haiku 5.5, the model for fast, cost-effective tasks:

```bash
ant messages create \
  --model claude-haiku-5-5 \
  --max-tokens 1024 \
  --message '{role: user, content: "Name three sorting algorithms."}'
```

A heredoc supplies the body as YAML. This request goes to Claude Sonnet 5.6, which suits tasks that need both speed and intelligence:

```bash
ant messages create <<'YAML'
model: claude-sonnet-5-6
max_tokens: 1024
messages:
  - role: user
    content: Hello, Claude
  - role: assistant
    content: Hello!
  - role: user
    content: Can you describe LLMs to me?
YAML
```

The `assistant` line was written by hand, which the API allows. It would become a prefill (text for Claude to continue) only if it were the last message, and Claude Sonnet 5.6 rejects a prefill with a 400 error.

The first request looks like this in Python:

```python
import anthropic

message = anthropic.Anthropic().messages.create(
    model="claude-haiku-5-5",
    max_tokens=1024,
    messages=[{"role": "user", "content": "Name three sorting algorithms."}],
)
print(message)
```

A request's `content` may be a string or an array of blocks. The reply has type `message` and role `assistant`, with a `content` array of blocks, a `stop_reason` such as `end_turn`, and token counts in `usage.input_tokens` and `usage.output_tokens`.

Older scripts may name the previous models, Claude Sonnet 5.5 (`claude-sonnet-5-5`) and Claude Haiku 4.5 (`claude-haiku-4-5-20251001`). Neither these two nor Sonnet 5.6 and Haiku 5.5 require 30-day data retention.